**Too many failures filed under "unknown error"**

Dmitri's Ruby gateway maps Claude API error codes to specific messages for the developers behind it. His table dates from early December 2026, so any code added later falls into a generic bucket. He wants to bring it up to date.

The Anthropic Ruby SDK added these error codes in the second half of his gap:

| Version | Date | Code |
|---|---|---|
| 2.21.0 | 2026-12-14 | `mcp_server_name_invalid` |
| 2.23.0 | 2026-12-18 | `organization_mcp_servers_disabled` |
| 2.23.0 | 2026-12-18 | `organization_media_urls_disabled` |
| 2.23.0 | 2026-12-18 | `schema_compilation_rate_limit_exceeded` |
| 2.24.0 | 2026-12-21 | `cmek_not_approved` |

The last one, `cmek_not_approved`, was added to message creation, so Dmitri handles it where his gateway creates messages. Upgrading to 2.24.0 covers all five, and he gives each its own row in the mapping table.